**I switched our self-hosted Claude Managed Agents server to a model gateway. What's the minimum I have to fill in?**

Set `inference.provider: gateway` first. The model gateway settings and the gateway credential settings apply only with that provider value. Four settings then become required, and none of them has a default:

- `inference.gateway.url`: the URL that receives model calls.
- `inference.gateway.format`: the request format that your gateway accepts.
- `inference.gateway.model_map`: each model ID that agents can name, mapped to the ID that the gateway expects.
- `inference.credentials.supplier`: where the gateway's credential comes from.

The supplier you pick brings its own required settings. With `env`, for instance, you also need `inference.credentials.env.var`. Plan on editing the YAML settings file, because `model_map` has no environment variable.